**Plugins in incognito chats**

An incognito chat in Claude Desktop on third-party platforms (3P), enabled with `incognitoChatsEnabled` in version 20.10192.0 or later, loads plugins according to where they came from. The organization's plugins load, and so do plugins from the organization's marketplaces. Their hooks receive prompts and tool results, as in any chat. Two groups don't load: plugins that the user uploaded, and plugins that the user installed from a marketplace that isn't the organization's.